`permissionDecision`, `permissionDecisionReason` and `systemMessage` are three output fields that a `PreToolUse` hook callback in the Claude Agent SDK can return together. A `PreToolUse` hook is your own callback function, run before a tool call. Setting `permissionDecision` to `'deny'` stops that call. `permissionDecisionReason` carries the explanation to the model, and `systemMessage` shows the user what happened. A Python callback might return:

```python
return {
    "systemMessage": "Remember: system directories like /etc are protected.",
    "hookSpecificOutput": {
        "hookEventName": input_data["hook_event_name"],
        "permissionDecision": "deny",
        "permissionDecisionReason": "Writing to /etc is not allowed",
    },
}
```